Deprecated describes the status of `budget_tokens` on Claude Opus 4.6 and Claude Sonnet 4.6. Requests that set `thinking.type` to `"enabled"` with a fixed budget, known as extended thinking, continue to work on these two models in the Claude API, which is why a rollback from adaptive thinking is possible there. Rolling back puts the application on that deprecated setting again. The same setting fails on Claude 4.7 and later models, Claude Opus 5.6 among them, which return a 400 error for `"enabled"`.